# A hook script that does its own setup

Omar runs infrastructure for a small studio, and his plugin's hook calls a shell script. The script installs a package, stores `$(date)` in a variable, and then calls a second helper file in the plugin. The hook's command itself is clean, yet the developer portal's validation for the Claude plugin directory shows **Scripts the validator couldn’t follow** and holds the plugin for a reviewer.

Validation also examines each script that a hook or an MCP server runs. To avoid the hold, those scripts should contain no package installs, no command substitutions, no calls to other files in the plugin, and no package launchers, which are commands such as `npx` or `uvx` that download a package and run it. The only shell variable to use is `${CLAUDE_PLUGIN_ROOT}`, which Claude Code sets to the plugin's installation directory. Omar rewrites the script as one self-contained file.